**Plan Review: A Draft Claude Cowork Deployment**

An administrator submitted a draft plan for deploying Claude Cowork, the Claude product that executes multi-step tasks on a user's behalf, across an enterprise. The reviewer's comments follow each item.

**Draft: "Day one: sign in to the admin console and start configuring."**
Move this later. The planning and prerequisite steps belong before any work in an admin console.

**Draft: "Nothing else begins until the security review is finished."**
This ordering is unnecessary. The security review can run in parallel with the other steps.

**Draft: "Technical scope: control who gets access."**
Access is one of three parts. The technical setup builds delegation infrastructure, in which identity controls determine who can delegate work to Claude, connectors supply the tools Claude uses to do that work, and observability lets admins see what is happening. The draft needs to cover the second and third parts too.

**Draft: "Skip connectors."**
Reconsider this item. Connectors link Cowork to a user's apps, services, and data sources, and Cowork is at its most powerful with those links in place. Slack, Google Workspace, and M365 are examples.

**Draft: "Pilot group: the IT team."**
Widen the group. Identify 2–3 internal champions in each department and include them in the pilot. Once the technical setup is complete, these are the people who drive adoption among their peers.